**Is `interaction.sequence` the turn number in a session?**

*Q: I've been treating `interaction.sequence` as "turn N of this session" in Claude Code traces. Safe? Also, how can I tell whether a span joined my application's trace?*

It isn't safe. On the `claude_code.interaction` span in the tracing beta, `interaction.sequence` starts at 1 and counts interactions per Claude Code process, not per session.

For the second question, read `parent.source` on the same span. The value `env` means the span was parented under an inbound `TRACEPARENT` environment variable, which carries W3C trace context from the calling process. The value `none` means the span started its own trace. Only Agent SDK sessions and non-interactive sessions started with `-p` read an inbound `TRACEPARENT`; interactive sessions ignore it.